**Q: When is it worth changing the default span content size for Claude API OpenTelemetry traces, and in which direction?**

It depends on what your observability pipeline can take. In Full content mode, where spans include prompts and responses, the default cap is 0.75 MB per span. Go up, or remove the limit altogether, if your observability platform accepts larger payloads and you want long prompts and responses kept whole. As a sizing guide, a full 1M-token context window needs about 4 MB. Go down if large requests are being rejected, whether by the platform itself or by a proxy sitting in front of it. The limit can be set in the Anthropic SDK and, for a destination, in the Console.